**Same request body, Opus 4.6 vs Opus 4.7: why does only 4.7 give a 400 on my thinking config?**

Check whether your `thinking` object contains `budget_tokens`, the fixed thinking-token budget. The Claude API treats that parameter differently across the two versions. On Opus 4.6 and Sonnet 4.6 it is deprecated. On Opus 4.7 and later, Sonnet 5 and later, and Fable / Mythos 5/5.1/5.2 it has been removed, so any request that includes it fails with a 400.

Adaptive thinking is the recommended setting for all of these models, Opus 4.6 included. Replace the budget with `thinking={"type": "adaptive"}` and the same configuration suits both versions.